The card **Auto mode switched to its built-in safety check for this session** appears in Claude Desktop Code sessions on an LLM gateway when Claude Code's built-in check replaces the model provider's review. Once a user selects **Continue**, the card stays hidden for 24 hours in that user's sessions on the same computer. Repeat tests of the gateway's Auto mode checks should therefore rely on the diagnostic report, exported from **Help > Troubleshooting > Generate Diagnostic Report**.